# Design note: classifying minted-token events from the Claude Code agent proxy

This note describes how a consumer of the Compliance API feed (`GET /v1/compliance/activities`) should label `ccr_agent_proxy_anthropic_oidc_token_minted` activities. Each one reports that the Claude Code agent proxy minted a short-lived identity token for an `anthropic_oidc` credential.

**Scope.** The type covers fresh token issuances only. Requests answered from the proxy's short-lived token cache mint nothing and leave no minted event, so request volume must come from the agent proxy network events.

**First label: record kind.** Branch on `issuance_path`, whose values are "broker_report", "direct", "proxy_record" and "unspecified". Events published before the field was introduced carry "unspecified", so the consumer should keep them as a separate group.

**Second label: live or test.** An empty `test_mint` marks a token for a live session. A non-empty one comes from the gateway verification test that runs as an admin registers a custom-gateway audience. That test uses a probe token labeled "wrong_subject", which the gateway must reject, and a control token labeled "right_subject", which it must accept.

**Third label: grant.** `grant_source` explains what allowed the session to use the credential's profile:

- "profile_binding" means a binding of the profile covers the session, for example a binding to its organization or agent. This value is reported even when a rule applies as well.
- "bundle_attach_rule" means a rule attached the profile to the session's Slack channel.
- "unspecified" is the remaining listed value.

**Parsing rules.** Only the mint broker's reports, where `issuance_path` is `broker_report`, set `grant_source`. Other events omit it, as do events older than the field. New values may be added over time, so the parser should pass unknown strings through instead of failing.